**`ant beta:organization:claude-tag`**

`ant beta:organization:claude-tag` is where the `ant` CLI exposes the endpoints of the Claude Tag API, the beta API through which Claude Enterprise organizations manage Claude Tag in Slack.

```
ant beta:organization:claude-tag
```

The CLI adds the `anthropic-version` and `anthropic-beta` headers to its requests, so they don't have to be supplied by hand. The SDK does the same for calls made through its Claude Tag namespace.